**Headers of the Delete a Vault endpoint**

Delete a Vault (`DELETE /v1/vaults/{vault_id}`), a beta endpoint in the Claude API, lists three request headers and marks each of them optional:

- `anthropic-version` is a string.
- `anthropic-beta` is an array of `AnthropicBeta` values.
- `anthropic-workspace-id` is a string.

The example requests for this endpoint set `anthropic-version: 2026-10-21` and `anthropic-beta: managed-agents-2026-04-01`. The example for Claude Platform on AWS also sets `anthropic-workspace-id`.